Anthropic managed or Google managed: a vineyard-software startup has not yet picked between the two forms of Claude Models on Google Cloud. Its harvest-planning agent must carry block-by-block ripeness observations from one week's session into the next, and the lead developer fears that the pending choice blocks that work.

The work can begin now. The memory tool lets Claude write what it learns to files under `/memories` and read them back in later conversations. It is Available through the Messages API for all models on Claude Models on Google Cloud (Anthropic managed), and equally on Claude Models on Google Cloud (Google managed).

Since the tool operates client-side, the piece to build is the startup's own handler. It runs each requested file operation against the team's storage, rejects traversal paths such as `/memories/../../secrets.env`, and returns the result in a `tool_result` block.